**Decision record: which model Cox Communications uses, and how it reaches it**

The June 29, 2026 Claude case study on Cox Communications records two linked decisions.

**Decision 1: Claude as the default model**

*Context:* Cox runs primarily on Amazon Web Services (AWS).

*Test:* The team ran side-by-side comparisons on its own use cases, and they confirmed Claude as the default.

*Reasoning:* Eric Pace, who leads Cox's AI Center of Excellence, said, "If you're going to work in AWS, use Anthropic by default. The outputs are more aligned to the business problems we're trying to solve, and they align to our responsible AI principles." The case study adds that the responsible-AI focus counted as much as performance for the 128-year-old family business.

**Decision 2: access through Amazon Bedrock**

*Owner:* Matthew Shorts, who runs the infrastructure organization at Cox.

*Reasoning:* Shorts said that Amazon Bedrock "already extended our existing footprint, and it fit very well into our security and observability principles that we already had across the organization."

*Effect:* Claude came under the same tooling and governance as Cox's other models, including the open-weight models that Cox runs and fully controls on-prem. Under what Shorts called a strong runtime security requirement, Cox can view all calls in and out and can potentially step in and stop one that drifts from standards, for example by straying off-brand or against data-protection rules.

**Where security appears in the build effort**

Security was also among the larger uses of the builders' time. Claude Code changed how fast the building went, and Accenture's Katherine Mohrig said that only about 25% of the team's time was spent on actual development. Most of the effort went to data enrichment, validation and cleansing, security gateways, and partnering with the business for testing and buy-in.